A freelance copywriter has been hired by a bike-repair chain and must decide which search terms to write for first. A long unsorted list of terms would not help him choose.

The keyword opportunity table from the `/seo-audit` skill in Anthropic's marketing plugin (anthropics/knowledge-work-plugins) gives a ranked shortlist. The skill tells Claude to include 15-25 keyword opportunities, sorted by opportunity score, under these columns:

```
| Keyword | Est. Difficulty | Opportunity Score | Current Ranking | Intent | Recommended Content Type |
```

The opportunity score is high, medium or low. It combines three factors: search demand, difficulty, and relevance to the user's business, so demand alone does not decide it. The copywriter runs `/seo-audit` on the chain's domain, starts from the top rows, and reads the last column to see what type of content each keyword calls for.